**Why is Field monitor's deployment message only one sentence long?** The agent is supposed to search, cluster and publish, yet the deployment barely tells it anything. Did I miss part of the file?

You have the whole thing. This Claude Managed Agents quickstart splits its instructions in two. The standing instructions, covering which sources to search, how to cluster, what counts as signal and writing to Notion, are the Markdown body of `agent.md`. The deployment carries only the per-run trigger, a `user.message` in `initial_events`:

```yaml
initial_events:
  - type: user.message
    content:
      - type: text
        text: |-
          Run your scan for the past 7 days and write this week's digest.
```

To see how the scan is done, read the text below the frontmatter in `agent.md`.